Priya maintains a payments library, and her security check shows green on a pull request. She wants to know whether the code was actually judged or the run simply passed.

The Claude Security GitHub Action (`anthropics/claude-plugins-official/plugins/claude-security`), which scans code for vulnerabilities, answers this with one of its three outputs:

- `skipped` is `true` on a run that passes without a verdict. It is also `true` on every run given the input `report`.
- `report` is for the second job. A job that receives this value through its input `report` drafts and posts only the suggested fixes.
- `receipt` is for the step named `Receipt`.

Priya should read `skipped` on the scanning job. On a second, fix-posting job it is always `true`, so there it says nothing about whether the first job reached a verdict.